The Claude Messages API supports six models from the Claude 4 series. Four are Opus models: `claude-opus-4-8`, `claude-opus-4-7`, `claude-opus-4-6` and `claude-opus-4-5-20251101`. One is a Sonnet model, `claude-sonnet-4-6`, and one is a Haiku model, `claude-haiku-4-5-20251001`. These IDs are the values that go in a request's `model` parameter. Claude Opus 4.5 is deprecated on Anthropic-operated platforms.